**Q: Will my scores come out in a different format depending on which report script the Claude API skill runs? I see two of them mentioned for evals.**

No. The Claude API skill has two report builders under `shared/evals/report/`: `build-report.mjs`, the full viewer, and `build-report-lite.mjs`, the lightweight one. Both read the same flow directory, `.claude/hillclimb/<flow>/` in your project, which holds the eval's results and traces. Both also write the same `trajectory/scores.tsv`.

The HTML report is where they differ, because the full viewer shows more. The choice is settled by what is on disk: run `build-report.mjs` if it exists next to the lite builder in the extracted skill directory, and run `build-report-lite.mjs` otherwise. The full builder is not extracted with the skill, so it is usually absent.